**Installing one project's dependencies for Claude Tag**

A Slack channel works on a repository whose dependencies must be installed before Claude can do much with it. Adding those steps to the Claude Tag environment would put them in a configuration that Owners control, while the repository's maintainers are the ones placed to keep them up to date. So single-repository setup lives inside the repository, in a file Claude reads as it begins working there: `CLAUDE.md`.